Science teachers at a tutoring company have Cowork build quizzes as artifacts, the generated content that a session produces. A developer collecting those quizzes from Compliance API transcripts reads only the assistant's replies and finds sentences like "Here is your quiz" with no quiz attached.

The parser is looking in the wrong part of the record. In Claude Enterprise session transcripts, content generated for an artifact sits inside tool-call inputs, so the collector should read the `tool_use` inputs. Each input is truncated to 10,000 bytes by default, with up to about 1 MiB on request.

The conversational parts are simpler: user prompts arrive as `text` blocks, and assistant responses are text output only. This layout holds for local sessions on users' machines and remote sessions in the cloud alike.